Ever since her admins chose a company-wide starting model, Thandiwe can't find a row in Claude Code's `/model` picker for the model family her account used to start on. The teammate beside her has that row. She wants it for a single session of tricky refactoring.

The difference is the installed version. Their company, on a Claude Enterprise plan, set an organization default model from a different family than their account type's usual default. In Claude Code v2.1.196 through v2.1.198, the picker has no row for the usual family in that situation. As of v2.1.199, the picker keeps a separate row for it alongside the Default row, so members can still switch to it for a session.

Thandiwe is running one of the three affected versions. Moving to v2.1.199 or later gives her the row her teammate sees.